Suppose code running in a Claude Code Code Mode session makes a particular tool call that you want stopped. The auto mode classifier's natural-language block lists, `autoMode.hard_deny` and `autoMode.soft_deny`, work at a different level in this kind of session: the classifier weighs them against the entire piece of code ahead of execution. The mechanism that targets the individual call is a `permissions.deny` rule.